**Value, growth and quality screens compared**

The idea-generation skill, part of the market-researcher plugin in Anthropic's anthropics/financial-services repository, has Claude run stock screens according to the investing style that the user picks. Three of its screens cover value, growth and quality, and each has six criteria.

| Value screen | Growth screen | Quality screen |
|---|---|---|
| P/E below sector median | Revenue growth above 15% year over year | Consistent revenue growth for 5+ years |
| EV/EBITDA below historical average | Earnings growth above 20% year over year | Stable or expanding margins |
| Free cash flow yield above 5% | Revenue acceleration (growth rate increasing) | ROE above 15% |
| Price/book below 1.5x | Expanding margins | Low debt/equity |
| Insider buying in last 90 days | Return on invested capital above 15% | High free cash flow conversion |
| Dividend yield above market average | Strong net retention (above 110% for SaaS) | Insider ownership above 5% |

P/E is the price-to-earnings ratio, EV/EBITDA is enterprise value divided by earnings before interest, taxes, depreciation and amortization, ROE is return on equity, and SaaS is software as a service.

Several contrasts stand out. Growth requires margins to expand, while quality also accepts stable margins. A 15% return threshold appears twice, on invested capital for growth and on equity for quality. Insiders matter to value through recent buying and to quality through the size of their stake.

A stock that passes is only a starting point. In the skill's words, "Screens surface candidates, not conclusions", and every screen output needs fundamental work. The skill adds that the best ideas often come from intersections, for example a quality company trading at a value price because of a temporary headwind.